A company that already holds a no-retention arrangement on one Anthropic organization shouldn't assume it follows workloads into Google Cloud. Setting up Claude Models on Google Cloud (Anthropic managed) creates a new, separate Anthropic organization, and arrangements made for a different organization don't extend to it. The arrangement in question is called zero data retention, or ZDR. The person to ask for ZDR on the new organization is the company's Anthropic account representative.